**`stop_sequences=["</category>"]`**

`stop_sequences` is a parameter of `client.messages.create` in the Anthropic Python SDK that gives strings at which Claude stops generating. The Claude Cookbook classification guide sets it to `["</category>"]` and has the prompt request the label between `<category>` tags. With that setting, Claude Haiku 5.5 stops right after the label, and the closing tag is trimmed from the reply. The text that comes back has the form `<category>Label`, which keeps parsing reliable.

```python
response = client.messages.create(
    messages=[{"role": "user", "content": prompt}],
    stop_sequences=["</category>"],
    max_tokens=4096,
    model="claude-haiku-5-5",
)
```